To inspect an environment and its work on Claude Platform on AWS, a principal might fetch the environment with `GET /v1/environments/{id}`, view its work items with `GET /v1/environments/{id}/work`, open one item with `GET /v1/environments/{id}/work/{work_id}`, or read work statistics with `GET /v1/environments/{id}/work/stats`. All four reads are authorized by one AWS IAM action, `aws-external-anthropic:GetEnvironment`. Polling at `GET /v1/environments/{id}/work/poll` is different: although it uses `GET`, it belongs to `ProcessEnvironmentWork`.